**Worked example: scoping Contentful MCP tools for two environments**

This hypothetical example uses Per-Space MCP Permissions, a feature of the Contentful Remote MCP App described on the Claude marketplace listing for the Contentful MCP plugin. The feature configures which tools are exposed to AI clients environment by environment, so that access is limited to what each team or workflow needs. A tool is a named operation that an AI client can be allowed to use.

Suppose an administrator looks after two Contentful environments.

**Environment A serves a workflow that handles entries and assets.** The relevant listed tools include `create_entry`, `append_entry_field`, `archive_entry`, `delete_entry`, `archive_asset`, `delete_asset` and `create_upload_session`. The workflow adds and archives material but never deletes it. The administrator exposes five of the seven and leaves out `delete_entry` and `delete_asset`.

**Environment B serves developers who work on content types.** The listed tools for that job include `create_content_type`, `delete_content_type`, `delete_content_type_field` and `disable_content_type_field`. The developers need all four, so all four are exposed here and none is exposed in Environment A.

**A third group remains.** The listing also names `create_environment`, `delete_environment`, `create_locale`, `delete_locale` and `create_tag`, which cover environments, locales and tags. The developers need only to add locales and tags, so Environment B receives `create_locale` and `create_tag`. Neither team needs the other three tools, and they stay unexposed in both environments.